A tech lead kept adding house rules to the file that guides Claude's automated reviews of his team's code. Some reviews seemed to skip rules, and he couldn't tell whether Claude had overlooked them or never received them.

The file is REVIEW.md, which holds instructions for Code Review, and its instructions can be cut or left out of a review for exceeding a size limit. The Claude Code 2.1.280 release (September 22, 2026) improved the Code Review check run to say when that happened. The message names the file and the limit.

He should open the check run for a review that missed a rule and look for that message. If it appears, he can shorten the named REVIEW.md until it fits within the limit the check run states.